**Self-check: predict what Claude shows when someone adds your connector**

Assume Anthropic enabled sign-up from your connector days ago, so Claude normally offers a dialog box with **Continue with Claude** and **Use a different login**. Signing in with Claude is in beta.

**1. Someone adds the connector in Claude for Android.** No dialog box appears, and Claude for iOS behaves the same way.

**2. A person sets up the connector for a whole Team organization.** That person sees none, but members do on first connecting. None appears where an admin manages how members sign in to the connector.

**3. A Claude Enterprise user adds it from the listing.** None appears, although the connector's test page on claude.ai can show it to Enterprise accounts.

**4. A user adds a plugin (a bundle of connectors and tools) holding your connector and others.** None appears at that point, but it can during the plugin's setup.

**5. A connection failed and the button says Reconnect.** None appears. **Re-authorize** has the same effect, as do adding your server as a custom connector and showing a pre-connection form such as a region picker, server URL field, or other required field.

**6. A user who already completed sign-in wants to see it again.** They remove the connector and add it back.

**7. The dialog box appears, but both choices lead to the same place.** Check three causes in sequence. A browser logged in to your product may be sent straight to your permission screen, so log out and retry. An authorization URL with its own `idp_hint` value stops Claude from adding `idp_hint=claude`, which you report to Anthropic support. Last, your server may not read `idp_hint`.